A customer waiting in a live help widget notices every delay, yet the answers still have to be intelligent. When speed is the critical requirement for a Claude API application like this, the developer wants the model with the fastest response times that also maintains high intelligence. Anthropic's model for that case is Claude Haiku 5.5, requested with the API model ID `claude-haiku-5-5`.